**Can I just `COPY` my whole Anthropic config directory into the container image?** *Seemed simpler than picking files.*

Don't copy all of it, because part of that directory is secret. An Anthropic profile, the named configuration that the Claude SDK and the `ant` CLI read, is stored as two files:

| File | Sensitivity |
| --- | --- |
| `<config_dir>/configs/<profile>.json` | Non-secret |
| `<config_dir>/credentials/<profile>.json` | Secret |

The file under `configs/` is safe to build into an image or commit to a repository. The one under `credentials/` holds the cached access token, and the SDK writes it with mode `0600`. Copy only the config file for the profile you need, such as `configs/production.json`, and leave `credentials/` out of the image.